Two studios co-developing a game want Claude Fable 5.2 to draft character dialogue through the Claude API. Each uses its own organization, and each asks whether a setting must change first.

Claude Fable 5.2 is a Covered Model, meaning it requires 30-day data retention unless the organization qualifies to use it with zero data retention. The answer depends on each studio's arrangement.

The first studio has standard data retention. A Claude API organization with standard data retention already meets the 30-day requirement, so it has no retention setting to change.

The second studio has a legacy zero data retention (Legacy ZDR) arrangement. It can meet the requirement by enabling 30-day retention for a workspace on the Claude Console **Data retention** page. That workspace's requests to every model are then covered by the setting, and the studio's other workspaces keep Legacy ZDR.